Halfway through November, an advertising agency moves a campaign's claude.ai project to a different budget and changes its `cost_code` label from `CC-4410` to the new code. The developer who runs the chargeback job expects the whole month under the new code, yet the first two weeks still show `CC-4410`.

This is how the Usage and Cost Analytics API attributes usage in its reports by project tag, a beta feature for Claude Enterprise organizations. A project tag is a key and value on a claude.ai project, and usage counts toward the value that the project had when the usage occurred. Setting, changing, or removing a tag doesn't move earlier usage.

The campaign's early November cost therefore stays with `CC-4410`, and only later usage counts toward the new value. Likewise, tagging a project for the first time leaves its earlier usage with a `null` value.